**Trading seats when every Premium seat is taken**

Suppose a legacy seat-based Claude Enterprise plan has ten Premium seats, all in use, and two members need to trade places: User A should drop to Standard, and User B should rise to Premium. Buying an eleventh Premium seat isn't necessary if one seat is emptied first. In Organization settings > Members, User A is taken off Premium, User B is set to "Premium" and occupies the freed seat, and User A is then set to "Standard." The setting that takes User A off Premium in the first step is "No seat assigned."